**Q: New Claude for Government tenant. I can sign in, nobody else can. Readiness shows "Register a domain" unfinished. Related?**

Yes, directly. **Register a domain** is one of the tenant-level checks on the Readiness page of the tenant admin portal, covering something that all organizations in the tenant depend on. While the tenant has no verified domain, sign-in is limited to tenant administrators, who get in through an emailed link. That explains why your account works and your colleagues' attempts don't. You clear this check yourself as tenant administrator, under **Domains**, and it takes at least one domain that has been verified.